Ben's release automation dispatches sessions from the CLI. They lack the claude.ai connectors that appear whenever he starts a session by hand, and he considered having the session fetch them with its own token.

That route is closed. In Claude Code self-hosted environments (public beta, Team and Enterprise plans), connector delivery is server-driven. When it's enabled for the organization, Anthropic's control plane delivers the connectors configured on claude.ai to interactively-created sessions, through server-provided MCP configuration routed through `api.anthropic.com`. The session child's OAuth token carries no scope for fetching connectors, so the child doesn't try.

Sessions created programmatically, such as CLI dispatches, don't receive connector delivery. Ben gives them MCP servers from another source, for example at image build time:

```dockerfile
RUN claude mcp add --scope user --transport http internal http://mcp-gateway.svc.cluster.local:8080
```

A committed `.mcp.json` or a wrapper's `--mcp-config` file are other options.